Keiko maintains a drop-in language café app where people wander in and out all evening. She needs to know what to release when one person goes, and what to release when she herself exits.

The Zoom plugin's video-sdk/windows skill splits cleanup in the Zoom Video SDK for Windows across two callbacks. Both work on `subscribedUsers_`, a map from each user to their video canvas, and on `videoWindow_`, the display window. `onUserLeave` loops over the departing users. For each one found in the map, it calls `canvas->unSubscribeWithView(videoWindow_)` and erases that user's entry. `onSessionLeave` unsubscribes every tracked canvas and then clears the map:

```cpp
void onSessionLeave() override {
    for (auto& pair : subscribedUsers_) {
        IZoomVideoSDKCanvas* canvas = pair.second;
        if (canvas) {
            canvas->unSubscribeWithView(videoWindow_);
        }
    }
    subscribedUsers_.clear();
}
```

Both paths check that the canvas is not null before unsubscribing.